`STATES.md`, the Medicaid policy scrape checklist in the `anthropics/healthcare` fraud-detection skill, lists three states that publish rule-based policy as PDFs. Mississippi's Administrative Code Title 23 has 39 per-Part PDFs on one flat index, plus a link to a PDF of the entire code. New Mexico's Program Rules are NMAC 8.3xx, about 75 per-part PDFs in total. Nebraska's Title 471 NAC is about 43 per-chapter PDFs on the Secretary of State's rules portal, a React application where curl returns 200 but HEAD requests return 405.